An event-planning bot built on Claude Opus 5.6 should look up live conditions before advising on an outdoor reception. Requiring the call with `tool_choice` type `tool` isn't possible, because Claude Opus 5.6 returns a 400 error for it.

The approach that works in the Claude Messages API is to keep `tool_choice` at `auto` and name the tool in the `user` message. In the Python SDK:

```python
messages=[{"role": "user", "content": "What's the weather like in London? Use the get_weather tool in your response."}]
```

This wording is a request, and it carries no guarantee. Under `auto`, Claude can still reply without making the call. The bot's code should therefore look through the response content for a `tool_use` block, the block that carries a tool call's name and input, and handle the case where none appears before it assumes there is a `get_weather` call to run.